**Q: Creating a federation issuer on the Claude API. Any special error codes?**

One. The Create Federation Issuer endpoint, `POST /v1/organizations/federation_issuers`, has a single endpoint-specific error code: `sandbox_egress_restricted`, which comes back with HTTP status 403. This is the endpoint that registers an OIDC issuer for Anthropic to trust for workload identity federation in your organization.

To detect the error, check for a 403 status and read `error.details.error_code` in the response body, where the value will be `sandbox_egress_restricted`. That code isn't the only way the call can fail. The endpoint can also return the Claude API's general HTTP errors, and a `name` already used in your organization returns 409.